A crash on a missing key sent a vineyard tour operator's developer to a quick patch: default to an empty dictionary and carry on. The script stopped crashing, but those same Anthropic access records now fail their hash check.

The patch produced `{"id":null,"parent":null,"type":null}`, which is not what Claude Platform's Access Transparency transparency log (beta) stores. Each event is hashed as a leaf of canonical JSON. When the Compliance API's Activity Feed leaves out `resource_details` or `actor`, or serves either as `null`, the leaf's value for that key is a single `null`. This path runs often, because many access events have no `resource_details`.

```python
rd = event.get("resource_details")
leaf["resource_details"] = None if rd is None else {
    "type": rd.get("type"),
    "id": rd.get("id"),
    "parent": None,
}
```

The key itself stays, since it is required, and serializes as `"resource_details":null`. Apply the same test to `actor`.